A procurement analyst at a large manufacturer is preparing a one-page briefing on legal software vendors for the general counsel. For each vendor he needs two things: how the product describes itself, and who is said to use it for what kind of work.

For Harvey, the legal AI platform powered by Claude, both answers appear in its Claude Marketplace listing. The listing calls Harvey "the operating system for legal and professional services." It says that global law firms and Fortune 500 enterprises use the product, and it names four kinds of work: contract analysis, due diligence, compliance, and litigation. In his briefing, the analyst should attribute these statements to the listing, because providers on the marketplace are responsible for their own product descriptions.